File size limits for managed MCP servers in Claude Desktop on 3P, version 19.56994.0 or later, differ by direction. Each file that Claude sends can be up to 499 MB, and less for Gmail, Google Drive, and Microsoft 365. Each file that Claude saves can be up to 500 MB. Code sessions get higher limits for saving in Claude Desktop 20.12914.0 or later: up to 1,000 files from one call, each up to 5 GB and together up to 50 GB.